A developer at a cosmetics brand compares the conversation saved in the database with the request that went to the API. The request has a cache marker on one message, and the saved copy has none. He also wants to know which settings govern the model's thinking.

Both observations match how `shopping_agent_runtime` works in Anthropic's commerce-agents repository. Each model call carries a cache breakpoint on the newest persisted message, a behavior named `rolling_conversation_cache`. The breakpoint is placed on the outgoing request only, which is why the stored messages do not show it.

Each model call also sends thinking in `thinking_mode` at `thinking_effort`. Those two names are the ones to look up for the mode and the effort level. To check the breakpoint, the developer inspects the outgoing request and looks at the newest persisted message.